**I'm sketching a data class for workspaces before I call anything. Which top-level keys show up when the Claude API returns one?**

The example 200 response for Get Workspace (`GET /v1/organizations/workspaces/{workspace_id}`, in the Claude API's beta organization workspaces group) has twelve top-level fields:

- `id`
- `archived_at`
- `compartment_id`
- `created_at`
- `data_residency`
- `display_color`
- `external_key_id`
- `name`
- `tags`
- `type`
- `user_profile_id`
- `inference_data_privacy`

In that example, `data_residency`, `tags` and `inference_data_privacy` are nested objects, and the other nine hold strings. The returned object is called `BetaWorkspace`, and its `type` is `"workspace"`. The list describes a sample response, so it tells you the names to expect without saying which fields are always present.